# Troubleshooting: a Claude Code library prompt that depends on setup

Several prompts in the Claude Code prompt library rely on a connection, a tool or an attachment. If one of them isn't getting the job done, check its prerequisite first.

**The prompt is supposed to create tickets from meeting notes.**

```
read @meeting-notes.md and write up the action items, then create a ticket in our issue tracker for each one, with acceptance criteria
```

Your issue tracker must be added either as a claude.ai connector or as an MCP server.

**The prompt refers to a GitHub issue or pull request.** This covers `read issue #312, implement the fix, and run the tests` and `review PR #247 and summarize what changed, then list any concerns`. Both need one of two things: the gh CLI (GitHub's command-line tool) authenticated, or GitHub added as a claude.ai connector. Also confirm that you replaced 312 or 247 with your own number.

**The prompt mentions a mockup.**

```
here is a mockup. build a working prototype I can click through, matching the layout and states shown
```

The image has to be supplied before you send the text. You can paste it, drag it in, or @-mention it.

**The prompt asks Claude to compare its output with a design.**

```
implement this design, then take a screenshot of the result, compare it to the original, and fix any differences
```

Two conditions apply. The design image must be provided first by pasting, dragging or @-mentioning it, and Claude needs a means of rendering the result and capturing a screenshot. Where you run Claude Code determines the fix:

| Where you work | What to do |
|---|---|
| Desktop app | Nothing, since the capability is built in |
| Terminal | Install the Chrome extension or a Playwright MCP server |